At the end of a long planning conversation with Claude, the owner of a small bakery has a workable holiday menu and a rough ordering schedule. He wants to keep the result somewhere he will find it, and he wants last year's supplier document brought up to date as well.

Because he keeps his notes in Mem, an AI notebook available in the Claude Marketplace, he can do both from the same chat. Once his Mem knowledge base is connected, the listing says, he can simply ask Claude to save chats into new notes and to edit and update living docs, which are documents that keep changing over time. The same connection lets him ask Claude to search the notebook for context, capture and recall ideas, and organize his AI workspace. He asks for a new note first, then for the supplier document to be revised.